An empty file is what remains if an error interrupts the write of edited content in a Python handler for `str_replace`, the replacement command of the Claude API's text editor tool. Invalid Unicode in the new content can trigger such an error. Substituting `?` for the invalid characters lets the write proceed, and the setting that does so is `errors="replace"`, passed alongside UTF-8 encoding when opening the file:

```python
with open(file_path, "w", encoding="utf-8", errors="replace") as f:
    f.write(new_content)
```

Here `new_content` holds the file's text after the replacement.